`org_model_default_updated` is a compliance activity in the Claude Compliance API feed (`GET /v1/compliance/activities`). It records that an administrator changed the default model setting of an organization or a role. The `action` field tells whether the default model was set or cleared, and takes one of three values: `"set"`, `"cleared"` or `"unspecified"`. The optional `default_model` field, a string or null, names the model chosen as the default when the action is set.